**Q: I run a small accounting firm and came across Meridian Connector for Xero. What is it, and where does it come from?**

Meridian Connector for Xero is a listing in the Claude plugin marketplace, found under claude.com/marketplace/plugins. It lets an accounting team delegate client accounting and production work to Meridian Starter, and the team does that delegating from Claude or from Cowork. The listing sums it up in one line: "Delegate client accounting work to Meridian Starter from Claude or Cowork." It presents the aim as freeing up the accounting team's time. The work runs across the Xero clients that the firm has authorized, and the listing page has an "Add to Claude" link.